Tax season has come around again, and Viktor, a bookkeeper, wants last year's Claude workspace back in daily use. He put it away in May and would rather not upload all of his checklists a second time.

An archived Claude project can be made active again in two ways. From the archived projects tab on the Projects page, Viktor locates the project, clicks the three dots ("..." button) in the upper right corner and selects "Unarchive." Alternatively, he navigates to the archived project itself, clicks the "..." button in the upper right corner and confirms that he wants to unarchive it.

Project knowledge, members and permission levels come back exactly as they were, so his checklists are still in place. Unarchiving is also the required first step before an archived project can be deleted.